**Design note: long report generation with claude-opus-5-6**

**Goal.** The service produces the longest report it can from inputs of unpredictable size, using the Claude Messages API through the Anthropic Python SDK.

**No input token calculation.** The service does not measure the prompt beforehand. It requests a large output and lets `stop_reason`, the field recording why generation ended, show which limit applied.

```python
response = client.beta.messages.create(
    model="claude-opus-5-6",
    messages=[{"role": "user", "content": prompt}],
    max_tokens=20000,
)
print(response.stop_reason, response.usage.output_tokens)
```

**Interpreting the result.** The service logs `response.usage.output_tokens`, the generated token count, for every report, next to one of these readings:

| `stop_reason` | Reading |
| --- | --- |
| `model_context_window_exceeded` | The context window filled, so the output is the maximum this input permits. |
| `max_tokens` | The output is exactly the requested amount. |
| Default case | The service records a natural completion. |

A simple version of this pattern sends all other values to the default case. This service also checks for `refusal` first and routes those requests to a fallback model.

**Continuation.** A `max_tokens` result triggers a follow-up request made of the prompt, the accumulated text as an assistant message, and "Please continue from where you left off." as a user message, within a fixed attempt cap. That step assumes Resumable Messages (beta, multi-request turns) is off. If the service enables it later, `content` will exclude the incomplete block and continuation must use that feature's resume procedure.

**If streaming is adopted.** The stop reason check would move to the `message_delta` event, the only event that provides the value. In `message_start` it is `null`.